**Q: Deploying Claude Sonnet 5.6 on Microsoft Foundry. Can I just accept the defaults and move on?**

Deploy it with **Custom settings** and choose the hosting option yourself. On Microsoft Foundry, the hosting option determines where your prompts are processed.

The default option is **Hosted on Azure**, and it comes with two limits. It doesn't support some features, and it isn't available to every Azure subscription. Before you pick it for Claude Sonnet 5.6, check that it covers the features your application uses and that your subscription can select it. The model ID for Claude Sonnet 5.6 on Microsoft Foundry is `claude-sonnet-5-6`.